Model Context Protocol (MCP) clients and sub-registries that consume the official registry's API would integrate more easily with a ready-made library. Providing one, whether produced by a generator or written and kept up by hand, falls under Client SDKs in the MCP Registry Working Group's scope. As of the charter's 2026-07-30 update, generating and publishing such SDKs was still at the Ideating stage, targeted for Q3 2026.